At a regional newspaper, reporters open Claude Desktop on whichever model they last chose, and the IT lead, Tomás, keeps emailing reminders about the one that the newsroom prefers. He has never set `inferenceModels`, and he would like new work to begin on one model without the emails.

The setting for this is `defaultModel`, which Claude Desktop v20.24353.0 (2027-01-05) added for third-party (3P) deployments. It names the model that new chats, tasks, and Code sessions start on when `inferenceModels` isn't set, which matches his setup.

Tomás should tell the reporters in advance, since `defaultModel` can replace users' own picks once. The order of the rollout matters as well: he updates all devices first, and only afterward puts `defaultModel` in a device profile.